Claude Managed Agents (beta, header `managed-agents-2026-04-01`) configures web domain restrictions on its agent toolset, which has separate entries for `web_search` and `web_fetch`. Each entry takes either `allowed_domains`, the only hosts the tool can reach, or `blocked_domains`, the hosts it can never reach. Managed Agents adds limits that the Messages API does not have: a list holds no more than 64 domains, every domain must be ASCII, and a domain listed for `web_fetch` cannot include a path.